**I think the `/claude-api` skill now leans toward Managed Agents when you ask it to build an agent. Have I got that right?**

You have. Claude Code 2.1.326 changed the `/claude-api` skill so that it builds agents on Managed Agents by default. The changelog states one exception: when you want to host the agent loop yourself, the default does not apply. In practice, a request to the skill for an agent starts from Managed Agents, and a developer who intends to run the loop on their own should say so, since that wish is the condition under which the skill departs from its default.